**A cleanup script reporting "not found" on retry**

A cleanup script that removes a group's installation setting might receive a `500` from the Plugins API for Claude Enterprise, try again, and be told the resource does not exist. That outcome is what happens when the original removal went through. The same holds for deleting a plugin and for retries after a `503` or a lost response. Confirm that the request's IDs are right, and then record the `404` as a completed removal.